Before adding a fourth action to her coworking-space booking agent, a Go developer looked at the switch statement that decides whether each requested action may run and wondered whether she had to keep maintaining it.

The SDK tool runners can take over that job for Claude Managed Agents (beta). They handle the logic of acting on each custom tool call's `evaluated_permission`: running on `allow`, holding `ask` calls until approved, and skipping on `deny`. This support exists in Python SDK 2.16.0, TypeScript SDK 1.16.0, Go SDK 2.17.0 and later versions, so she needs Go SDK 2.17.0 or newer.

One duty stays with her application: sending the `user.tool_confirmation` event that approves or denies an `ask` call. The version matters too. Older tool runners can run denied calls, so she should update to the latest SDK version before setting a policy on a custom tool.